**Two awkward cases in our version upgrade: every project shares the `javax` to `jakarta` change, and one library is used by teams outside our scope. How does modernize-brief plan those?**

Both fall under the uplift overrides in the code-modernization plugin's modernize-brief command. A dependency delta that every consumer shares, such as `javax` to `jakarta` or an ORM major version, forces a coordinated cut. It gets its own cross-cutting phase, not an incremental leaf-first one.

The library is a shared node with consumers outside the scope, which the preflight boundary check identifies. The phase that touches it needs an explicit decision among three options: keep it buildable for old and new consumers (multi-targeting, publishing both), widen the scope to include the consumers, or schedule the break. It is never silently migrated in place.